The `execute` method on a beta browser toolset driver (Anthropic Python and TypeScript SDKs) is where hooks go. Override it, call the parent's `execute` inside, and put your own code before and after that call, for example to time calls, log them, or redact results. The override has a side effect: the SDK regards all members (browser operations) as implemented, so use `configs` to disable any that your driver can't serve.